"API primer for Claude ingestion" names a Claude Platform resource whose intended reader is Claude itself. It is an API guide, kept concise, and it is meant to be ingested (taken in as input) by Claude. The URL is https://platform.claude.com/docs/en/claude_api_primer. It is listed under resources for AI ingestion, a group that it shares with llms.txt, the LLM-optimized documentation index.